Olu, an engineering manager at a utility, wants assurance that the original meter-reading code stays untouched while Claude works alongside it. He asks what actually stops an edit.

The commands in the code-modernization plugin for Claude Code are written never to edit `legacy/$system`, the folder holding or linking to the old code, but that is only a convention until something enforces it. Check 7 of the modernize-preflight command looks for that enforcement in `permissions.deny` lists.

The check is read-only: it instructs Claude never to edit a settings file and never to suggest loosening a permission. It reads whichever of these exist:

- the project's `.claude/settings.json` and `.claude/settings.local.json`
- user settings at `~/.claude/settings.json`, or `settings.json` in `CLAUDE_CONFIG_DIR`

Managed organization settings are not read. If Olu's IT department set a rule there, it would not show up in the preflight result.